**Which versions of the predefined tools like bash or web search can I pass in `tools`?**

Alongside custom tools (`BetaTool`), the `tools` array of the beta Claude Messages API accepts tool types that carry a date as their version:

| Tool | Versions |
|---|---|
| Bash | 20241022, 20250124 |
| Code execution | 20250522, 20250825, 20260120, 20260521 |
| Computer use | 20241022, 20250124, 20251124 |
| Text editor | 20241022, 20250124, 20250429, 20250728 |
| Memory | 20250818 |
| Web search | 20250305, 20260209, 20260318 |
| Web fetch | 20250910, 20260209, 20260309, 20260318 |

The date forms the end of each object's name, as in `BetaToolBash20250124`, `BetaCodeExecutionTool20260521`, `BetaMemoryTool20250818` and `BetaWebFetchTool20260318`. Memory is the only one in this table with a single version.